`ccr_agent_slack_binding_created` is a Claude Compliance API activity (`GET /v1/compliance/activities`) recording that a Claude Code agent was assigned to a Slack channel or workspace as its dedicated agent. It carries `agent_id`, `slack_channel_id` (e.g. "C01ABC...", empty for an assignment to the entire workspace) and `slack_team_id` (e.g. "T01ABC..."). A binding differs from an access scope, which grants the agent access to an additional channel beyond the assigned one.